Expect disconnections when shutting off a leaked connect token on an MCP tunnel in Claude Enterprise, since clusters and hosts that depend on that token lose their connection until a replacement arrives. To shut off a leaked token of either kind, an Owner opens the tunnel's page, matches the partial **Token** value in the **Connect tokens** or **Setup tokens** list, opens that token's three-dot menu, and chooses **Revoke**.